**Q: I read the Zoom plugin's raw screen-share example as subscribing only when a share first starts. A resumed share doesn't go down the subscribe path, does it?**

It does. In that Zoom Video SDK example for Windows, from the `anthropics/knowledge-work-plugins` repository, `onUserShareStatusChanged` reads `pShareAction->getShareStatus()` and calls its subscribe helper on either `ZoomVideoSDKShareStatus_Start` or `ZoomVideoSDKShareStatus_Resume`. It unsubscribes on `ZoomVideoSDKShareStatus_Stop`.

```cpp
ZoomVideoSDKShareStatus status = pShareAction->getShareStatus();

if (status == ZoomVideoSDKShareStatus_Start ||
    status == ZoomVideoSDKShareStatus_Resume)
{
    SubscribeToShareRawData(pShareAction);
}
else if (status == ZoomVideoSDKShareStatus_Stop)
{
    UnsubscribeFromShareRawData(pShareAction);
}
```

`pShareAction` is the `IZoomVideoSDKShareAction*` for one share stream. The two helpers are the app's own methods around the share's raw data pipe, and `SubscribeToShareRawData` returns early if that share action is already subscribed.